Requesting camera permission, closing other apps that use the camera and checking the network connection are three fixes the Zoom plugin for Claude suggests for video trouble in the Zoom Video SDK. The first addresses a black screen, possibly from denied permission. The second is for video that does not start, possibly because the camera is in use. The third is for poor quality, possibly due to limited bandwidth. All three sit under "No Video" in the plugin's Video SDK troubleshooting reference.